**`fallbacks: "default"` filters models for async tools**

`fallbacks: "default"` is a setting of server-side fallback on the Claude Messages API. In a request that has the wait tool, a running result (`status: "running"`) or a late result (a follow-up result for an async call), the API passes over fallback models that don't support async tools. An explicit list in `fallbacks` behaves differently: an unsupported model there returns a 400 error. The skipping can leave no fallback model for the category of the refusal, and in that case the refusal stands.